A finance lead runs the Claude Cookbook's chief of staff agent and finds the hiring report already written before she has seen how the agent meant to approach it. She wants to review the steps first. Plan mode fits: the agent comes up with a plan for her to approve before it takes any action.

The example is built on the Python Claude Agent SDK, and its `send_query()` helper accepts a `permission_mode` argument. The final demo ships with that line commented out, which is why the agent acted directly. Uncommenting it turns plan mode on:

```python
from chief_of_staff_agent.agent import send_query

result, messages = await send_query(
    "/budget-impact hiring 3 senior engineers. Save your insights by updating the 'hiring_decision.md' file in /output_reports or creating a new file there",
    permission_mode="plan",
    output_style="executive",
)
```

With the `#` left in front of `permission_mode="plan"`, no approval step is requested.